The Quality Register is the live dashboard that serves as the Quality command-center page in the Claude for Manufacturing plugin. Chain 2 feeds it, as does the quality half of Chain 5, and two skills write it: `ncr-writeup` and `root-cause-capa`. It carries open corrective actions, with the NCR (the nonconformance write-up) and the 8D included by reference.